**Giving a plugin skill the path to its own files**

When a skill, command, or agent in a Claude Code plugin tells Claude to run a bundled script, the instruction can't rely on environment variables. Commands executed with the Bash tool don't have the plugin path variables set, in the main session or in a subagent. The working method is to write the reference in the Markdown body itself, and Claude Code swaps in the real path at load time. The references are `${CLAUDE_PLUGIN_ROOT}` for bundled files, `${CLAUDE_PLUGIN_DATA}` for persistent data, and `${CLAUDE_PROJECT_DIR}` for the project root.